Asking plain-language questions about a Claude Enterprise environment, matching it against identity tools, and uncovering orphaned accounts or overprivileged users are tasks that security teams can perform in Sola Security's AI-powered platform. The data behind those answers, which covers activity, user access, and conversations, arrives through Sola's connection to the Claude Compliance API.